A laboratory liaison reads "serum chemistry" in a trial's visit table and cannot tell which analytes to order. The example Schedule of Activities in the NIH/FDA clinical trial protocol template, held in the clinical-trial-protocol skill of Anthropic's `anthropics/healthcare` repository, handles such detail with lettered footnotes attached to the row names.

Footnote a defines serum chemistry as albumin, alkaline phosphatase, total bilirubin, bicarbonate, BUN, calcium, chloride, creatinine, glucose, LDH, phosphorus, potassium, total protein, AST, ALT and sodium. Footnote b clarifies the pregnancy test row: it is a serum pregnancy test for women of childbearing potential.

The whole schedule, which lists the procedures at each study visit, is offered as an example to be modified as appropriate. The liaison asks the protocol team to add footnotes of this kind that spell out the panel for their own study.